Developers used to choosing between a dated model string and an undated one have no such choice to make with Claude Haiku 5.5. On the Claude API, Claude Haiku 4.5 offers two forms, `claude-haiku-4-5` and `claude-haiku-4-5-20251001`. Both give way to one fixed value during migration, which has neither a date suffix nor an alias alongside it: `claude-haiku-5-5`.